**Q: There are two zip files at the bottom of the Claude Academy MCP project setup lesson and I'm not sure which to grab. Does it matter?**

It does. Start with `cli_project.zip`, the starter project for the Model Context Protocol (MCP) chatbot in "Building with the Claude API". You keep building on it through the MCP lessons that follow, and it includes a README with setup instructions. Extract it to your preferred development directory and open your code editor in the project folder. The other file, `cli_project_COMPLETE.zip`, is the finished version of the chatbot and is meant for checking your work. Both files are under Downloads at the end of the lesson.